**Worked example: revising a PDF-processing Agent Skill after real use**

Suppose a developer maintains an Agent Skill for PDF work. A Skill consists of metadata (`name` and `description`), a main `SKILL.md` and bundled files that Claude reads as needed. The developer reviews a set of task runs and lets observed behavior, not guesses, drive each edit. The runs described here are hypothetical.

The first stop is the metadata. Because Claude relies on `name` and `description` to decide whether the Skill should trigger, the developer rewrites a description that named only the Skill's function so that it also says when the Skill applies.

Next comes file usage. One reference file was reopened repeatedly, so the developer considers moving its content into `SKILL.md`. Another was never accessed, which means it could be superfluous or could be badly signaled in the main instructions. A link to `reference/guide.md` went unfollowed, and the developer makes it more explicit and prominent. Files were also read in a surprising sequence, a hint that the structure may be less intuitive than intended.

Finally, the developer finds this line: "You can use pypdf, or pdfplumber, or PyMuPDF, or pdf2image, or..." That many choices is confusing, so it becomes a single default with one exception:

````markdown
Use pdfplumber for text extraction:
```python
import pdfplumber
```

For scanned PDFs requiring OCR, use pdf2image with pytesseract instead.
````